# Design note: where the environment key lives in a Kubernetes sandbox install

When Claude Managed Agents self-hosted sandboxes run on Kubernetes through the `cma-sandboxes` Helm chart, the most sensitive value is the environment key. Its holder can read every session in that environment and post tool results to it.

**One Secret, one reader.** The key is stored as `ANTHROPIC_ENVIRONMENT_KEY` in a single Secret, named `cma-environment` in the standard setup, beside `ANTHROPIC_ENVIRONMENT_ID` and `ANTHROPIC_BASE_URL`. The base URL is `https://api.anthropic.com` or a custom one. The simplest way to create the Secret is `kubectl -n cma create secret generic cma-environment` with one `--from-literal` per key. Only the dispatcher pod mounts it.

**The chart sees only a name.** The setting `environment.secretName` is all the chart receives. That lets the key stay in your own vault, under that vault's audit and rotation. The External Secrets Operator, or a comparable tool, writes a Secret of that name with the same three keys into the namespace, replacing the `kubectl` command. Because the dispatcher reads the key at startup, a changed key takes effect only after the dispatcher is restarted.

**Rights that lead to the key.** Each of the following can hand the key to whoever has it, so grant them in this namespace to as few people and service accounts as possible:

- Reading Secrets.
- Changing Secrets. `ANTHROPIC_BASE_URL` sits in the same Secret and decides where the dispatcher sends the key.
- Creating pods, or any object that makes pods.
- Changing a running pod.
- Running a command in the dispatcher's pod, or adding a debug container to it.